**What does the smallest tool definition look like for the tool runner in `@anthropic-ai/sdk`? I'd like typed arguments in my handler.**

In TypeScript, use the beta helper `betaZodTool`. It takes a `name`, a `description`, an `inputSchema` built with `z.object({...})` and an async `run` function. Individual fields can carry `.describe(...)`.

```typescript
import { betaZodTool } from "@anthropic-ai/sdk/helpers/beta/zod";
import { z } from "zod";

const lookupOrder = betaZodTool({
  name: "lookup_order",
  description: "Find an order's shipping status",
  inputSchema: z.object({
    orderId: z.string().describe("Order number, e.g., A-1042"),
  }),
  run: async ({ orderId }) => `Order ${orderId} has shipped`,
  eager_input_streaming: true,
});
```

The last option streams the tool's input as Claude generates it. Passing it inside the options works on SDK 0.136.0 and later. On earlier releases, spread it onto the returned tool instead: `{ ...betaZodTool({...}), eager_input_streaming: true }`.